Closing a finished build request is automatic in riv2025-long-horizon-coding-agent-demo, an archived Anthropic repository. The GitHub issue receives a post, is marked complete and is closed, all by the orchestrator script `bedrock_entrypoint.py`. That script acts only after the agent session manager, `claude_code.py`, has noticed a specific signal in the agent's output. The phrase that ends the build, emoji included, is "🎉 implementation complete".